# Decision Guide: Channel, DM or Group DM for Claude Tag

With Claude Tag, which is Claude working in your Slack workspace, the place where you tag Claude decides whose tools it uses and who sees the result.

**Is this shared team work? Use a channel.** Everything Claude does in the thread, including its checklist and results, is visible to everyone in the channel, and anyone can reply to steer the work. An admin sets what Claude can reach in each channel, and everyone who asks there gets the same access. By default you don't need a Claude account to tag Claude in a channel, and the work bills to the organization, although an admin can restrict who can invoke Claude.

```text
@Claude where are we on the launch checklist? Pull what's still open from this channel and #design-review.
```

**Is this a personal task? Use a one-to-one DM.** It runs on your own claude.ai account with your own connectors, not on the organization's account.

```text
Pull my afternoon meetings from my calendar and draft a one-line prep note for each.
```

**Is this shared work among a few people, with no need to create a channel? Use a group DM.** Claude uses the access an admin set for the workspace and the organization, and the organization is billed.

```text
@Claude draft a rollout checklist for the pricing page change.
```

| Place | Suits | Access Claude uses |
| :- | :- | :- |
| Channel | Shared team work | What an admin set for that channel |
| One-to-one DM | Personal tasks | Your claude.ai account and connectors |
| Group DM | Shared work among a few people | What an admin set for the workspace and the organization |